**How Create Invite uses purchased seats**

`POST /v1/organizations/invites`, the Claude API's Create Invite endpoint, handles seats automatically on plans that draw members from a finite pool of purchased seats. Each invite consumes a seat from the lowest tier that has availability. The caller cannot pick the tier, since the endpoint has no seat-tier parameter. If no seat is free, the request fails with a 400 error. The endpoint does not purchase a seat to make room for the invite.